A bioinformatics lab starts a fresh container whenever its agent has a sequencing run to analyze. The containers boot, but the worker inside has no idea which job is its own. The developer had been thinking of writing the details to a shared file.

Environment variables are the intended route in a self-hosted Claude Managed Agents environment. The orchestrator takes the `work` item yielded by the work poller and injects five values: the session ID, the work ID, the environment ID, a passed-through base URL and the per-session secret.

```python
env = {
    "ANTHROPIC_SESSION_ID": work.data.id,
    "ANTHROPIC_WORK_ID": work.id,
    "ANTHROPIC_ENVIRONMENT_ID": work.environment_id,
    "ANTHROPIC_BASE_URL": os.environ["ANTHROPIC_BASE_URL"],
    "ANTHROPIC_WORK_SECRET": work.secret,
}
```

The secret goes only into the sandbox serving that session and is never logged. `ANTHROPIC_ENVIRONMENT_KEY` stays out of this list.